If a mod that works locally stays silent in the Desktop app's Code tab, check which kind of Claude Code session is open. When the session runs on a remote machine over SSH and the mod exists only on your own computer, its hooks (event handlers) never reach that machine, since the Claude Desktop app doesn't copy them there. When the session is a WSL session, the cause is broader: mods are plugins, and WSL sessions in the Desktop app have no plugins available.